**Q: We already have a Conditional Access rule for Office 365 and our Claude SSO app. Doesn't that enforce app protection for Claude for Intune too?**

It doesn't. A Microsoft Entra Conditional Access rule that names only Office 365 or Claude SSO does not cover Claude for Intune, the managed version of Claude for iOS for Enterprise plan organizations that use Microsoft Intune.

To require app protection when employees sign in to Claude for Intune, configure the rule this way:

- **Target:** "All resources"
- **Grant:** Require app protection policy

The iPhone or iPad also needs Microsoft Authenticator installed.